**What fields come back from `claude plugin configure --json`?**

*Parsing this in a script. What's the shape?*

Claude Code (v2.1.285 or later) prints one JSON object on stdout, and its contents depend on whether you also pass `--values-stdin`, the flag that saves values read from stdin.

Without `--values-stdin`, the object carries the options' `schema` and `choices`, their starting `inputs`, and the option names grouped as `configured` and `unconfigured`.

With `--values-stdin`, the object carries the `saved` option names. It also carries the `unconfigured` names, but only when they could be read back, so your parser should tolerate that field being absent.

```bash
claude plugin configure formatter@my-marketplace --json
claude plugin configure formatter@my-marketplace --values-stdin --json < values.json
```

Here `values.json` holds a JSON object of single-line strings, such as `{"api_url": "https://example.com"}`.